The contact-center skill of the partner-built Zoom plugin for Claude advises treating Zoom Contact Center samples as architecture guidance, not as an immutable source of truth. When materials conflict, it sets this order for resolving them:

1. Current official docs.
2. Current platform API reference.
3. Latest shipped SDK headers/binaries.
4. Samples.

The advice appears as operational guidance in the skill's samples validation reference.